A freight-yard simulator is being ported from Java to Rust. The Java version asked Claude Sonnet 5 for long scenario files with `max_tokens` at 50,000 and no streaming. Identical settings in the Rust port return an error.

The SDKs differ in whether they check large non-streaming requests. The Rust SDK gives an error when `max_tokens` is over 21,333, and the Go SDK does the same for `MaxTokens` over 21,333. The C#, Java and PHP SDKs and the CLI never refuse for the models listed in Claude models. They raise nothing, and the request runs until its timeout.

That explains the port: Java never objected, though a slow request could still time out there. The threshold belongs to the SDK, not the Claude API, so the Rust code should stream the request or lower `max_tokens` to 21,333 or less.